An agent that runs on Claude Mythos 5.2 with an advisory token allowance needs another model choice on Claude Platform on AWS, where no Mythos model is listed for the feature. The options there are three Fable models (Claude Fable 5, Claude Fable 5.1, Claude Fable 5.2), five Opus models (Claude Opus 4.7, Claude Opus 4.8, Claude Opus 5, Claude Opus 5.5, Claude Opus 5.6), two Sonnet models (Claude Sonnet 5.5, Claude Sonnet 5.6) and Claude Haiku 5.5. With these, the Messages API supports task budgets in beta.